**The `expires_at` on an automatic raise in my Anthropic spend limit report is already in the past, yet the raised amount is still showing. Doesn't the limit drop back the moment it expires?**

No. In the `anthropic_beta_effective_spend_limits` data source of the Anthropic Terraform provider, `items.auto_raise.expires_at` is the RFC 3339 datetime at which the automatic raise expires, which is the start of the limit's next period. The limit keeps the raised amount until Anthropic reverts it some time later. Expiry and the revert are therefore separate moments, and between them `expires_at` can be in the past while the higher amount remains on the limit.